`anthropic.NewUserMessage` and `anthropic.NewTextBlock` combine to build a user turn for a streaming request in the Claude API Go SDK. The text block holds the prompt string, and the user message wraps that block. The result goes into `Messages`, which has the type `[]anthropic.MessageParam`. This request sets `Model` to `"claude-opus-5-6"` and `MaxTokens` to `64000` alongside it.

```go
stream := client.Messages.NewStreaming(context.Background(), anthropic.MessageNewParams{
    Model:     "claude-opus-5-6",
    MaxTokens: 64000,
    Messages: []anthropic.MessageParam{
        anthropic.NewUserMessage(anthropic.NewTextBlock("Write a haiku")),
    },
})
defer stream.Close()
```